Hex codes are scattered through the stylesheet of a brewery's tap list app, five soft hues share the screen equally, and the header fades through purple over a white page. The developer, who generated it with Claude Opus 4.6, has been recoloring each build by hand.

Each of those symptoms has a matching instruction in Anthropic's sample `<frontend_aesthetics>` system prompt, a snippet that guides Claude toward distinctive front ends. It tells Claude to commit to one cohesive aesthetic and to keep it consistent with CSS variables. It ranks dominant colors with sharp accents above timid, evenly distributed palettes, and it suggests IDE themes and cultural aesthetics as inspiration:

```text
- Color & Theme: Commit to a cohesive aesthetic. Use CSS variables for consistency.
Dominant colors with sharp accents outperform timid, evenly-distributed palettes. Draw
from IDE themes and cultural aesthetics for inspiration.
```

Its list of things to avoid calls out the brewery's header almost exactly:

```text
- Clichéd color schemes (particularly purple gradients on white backgrounds)
```

Both passages belong in the app's system prompt.